Two months after setting up Claude Code with Homebrew, a site reliability engineer hears coworkers discussing a feature that his copy lacks. He runs `claude --version` and sees the same number as on day one, although he assumed that the tool kept itself current.

Homebrew installations of Claude Code do not auto-update. New features and security fixes arrive only when he upgrades, and the command must match the cask (Homebrew package) that he installed. For the stable `claude-code` cask:

```bash
brew upgrade claude-code
```

For the `claude-code@latest` cask:

```bash
brew upgrade claude-code@latest
```

He installed the stable cask, so the first command applies; that channel is typically about a week behind the latest one. Automatic background updates come with Claude Code's native install, which is the recommended method.